For async tools, the feature in which a slow call is first answered with `status: "running"`, the Claude Messages API holds back from three jobs. It doesn't keep a connection open during a wait, it doesn't measure a timeout, and it doesn't report which calls are running. The conversation is its only source for a call's state: what the `messages` of a request contain determines what the API knows about that call.